**Deleting a spend limit with the Claude API**

The Claude API includes a beta organization endpoint named Delete Spend Limit. Its method and path are `DELETE /v1/organizations/spend_limits/{spend_limit_id}`, and each call removes one spend limit. The segment in braces is the only path parameter. It is called `spend_limit_id`, it is a string, and it carries the ID of the Spend Limit to be removed.

What the call is allowed to remove depends on the kind of organization that makes it. There are two cases.

In a Claude Enterprise organization, the target is a per-user override, meaning a spend limit set for one member in place of the limit that the member would otherwise inherit. Once the override is deleted, the member falls back to any inherited spend limit at that period. Deleting an override therefore does not necessarily leave the member without a limit, because an inherited one takes over if it exists. The Enterprise organization's other rows are out of reach: seat-tier, group and organization-level spend limits cannot be deleted through this endpoint.

In a Claude Console organization, the endpoint deletes organization limits and workspace limits. The organization's `usage_tier` limit is excluded and cannot be removed this way. Deleting organization and workspace limits through the API is in an early access preview.

The organization level is where the two cases differ most sharply. A Claude Console organization can delete its organization limit with this endpoint, under the early access preview, while a Claude Enterprise organization cannot delete its organization-level row with the same request.